Interactive pages from MCP (Model Context Protocol) servers came to Code sessions in Claude Desktop v19.9903.0 (2026-12-10), for third-party (3P) deployments. Such a page can load content from the websites that it names. That loading has a condition: the `coworkEgressAllowedHosts` setting must allow those websites.